An id ending in `@<marketplace>` marks a Claude Code plugin that you installed from a marketplace you added. The `<name>` before the `@` is the plugin's entry name in that marketplace's `marketplace.json`. A boolean under `enabledPlugins` in a settings file controls it, with `true` for on and `false` for off. This example enables one plugin and disables another from a marketplace called `team-tools`:

```json
{
  "enabledPlugins": {
    "formatter@team-tools": true,
    "linter@team-tools": false
  }
}
```